**Q: A teammate told me Claude Code slash commands can run shell commands to collect things like git status before Claude starts. True?**

Your teammate is right. The command-development skill in Anthropic's plugin-dev plugin says commands can execute bash commands inline to gather context dynamically before Claude processes the command. It suggests this for including dynamic context such as git status or environment variables, for gathering project or repository state, and for building context-aware workflows. For the exact syntax, the skill points to the bash execution section of its `references/plugin-features-reference.md` file, which it says has multiple working examples to avoid execution issues.